**I run a small People team and don't have weeks for an implementation. How long does it take to set up Claude for HR?**

Setup takes a few minutes, and you do it once. It has three parts:

1. **Connectors**, which give Claude access to apps your team already uses, such as Google Drive or Microsoft 365.
2. **A project**, which keeps your handbook, templates, and instructions in one place so that each chat started there uses them.
3. **The Human Resources plugin**, which adds a set of HR skills at once. A skill is a saved set of instructions for one task.

After that, the chats you open in your HR project start from your handbook and templates.